What the company offers, how a good conversation reads, and what the assistant must avoid are three things a developer has to convey when prompting a customer service bot on the Claude API. Anthropic's car insurance example, in Python, writes them in that sequence. Company and product facts go into constants whose names start with `STATIC_`. Model conversations follow in `EXAMPLES`, and the conduct rules come last in `ADDITIONAL_GUARDRAILS`. Only after all the pieces exist are they joined into one string, the task prompt named `TASK_SPECIFIC_INSTRUCTIONS`.